Subtracting a prompt's timestamp from its reply's timestamp spans the time from sending to completion in Claude Compliance API chat data for Claude Enterprise. The user's side is stamped at the moment of sending, while the assistant's side is stamped once Claude is done generating, not when it begins. Both values live in the same field name on entries of `chat_messages` from Get chat messages: `created_at`.